**Server timeout as a way to pause sooner**

The server timeout is one of the points at which the Claude API can pause a turn and return a resumption token under Resumable Messages, a beta feature for continuing an assistant turn across requests. Shortening the server timeout makes the turn pause earlier. Do this if a request can't run for 60 minutes. Once the paused response supplies an `available` token, a later request sends it back and Claude continues the turn.